**I'd like our sales lead to manage the Sales group's pooled budget in Claude Enterprise, and only that one. Can I grant that?**

Not that narrowly. Pooled group budgets (a shared monthly amount for a group) can be set by Owners, Primary Owners, members with the Billing role, and custom roles that include Billing (Can manage). A custom role with Billing (Can manage) would let your sales lead edit the Sales pool, but the Billing permission applies to the whole organization. Anyone able to change one group's pool can change every group's pool, so your sales lead would also be able to edit Engineering's or anyone else's.